Claude Console conversations fall outside what Anthropic's Compliance API returns: neither the prompt text nor the model responses are included. The same exclusion applies to Claude API workloads that authenticate with an API key. One exception exists, which is a flagged message returned by the Safety Cases API. Apart from such a message, an integration should not expect to retrieve prompts or responses from either of these two origins.